**I've got a subscription login and an API key floating around, and Claude Code is throwing auth errors. How do I tell which one it's actually using?**

Run this inside Claude Code:

```text
/status
```

You can run it at any time, and it shows which credential is currently active. Authentication errors, such as `Not logged in · Please run /login`, mean that Claude Code cannot prove who you are to the API. Compare the credential that `/status` reports with the one you intended to use, whether that is your Claude subscription sign-in or the key in `ANTHROPIC_API_KEY`.